`continuous_covariate_keys` is the argument of `scvi.model.SCVI.setup_anndata` that the scvi-tools skill's sysVI reference (bio-research plugin, `anthropics/knowledge-work-plugins`) uses to handle different sequencing depths. The reference first creates a `log_counts` column by applying `np.log1p` to `total_counts`. It then registers that column as a continuous covariate, together with `layer="counts"` and `batch_key="sample"`.

```python
adata.obs["log_counts"] = np.log1p(adata.obs["total_counts"])

scvi.model.SCVI.setup_anndata(
    adata,
    layer="counts",
    batch_key="sample",
    continuous_covariate_keys=["log_counts"]
)
```